A freelance engineer has found a small bug in a Go client library and wants to patch it by hand. Someone tells her that much of the library is produced by a tool, and she worries that her fix will vanish the next time that tool runs.

For the Anthropic SDK for Go (the anthropics/anthropic-sdk-go repository), CONTRIBUTING.md confirms the first part: most of the SDK is generated code, written by a generator. Her fear about losing the patch is answered too, because modifications to the code are persisted between generations. The guide attaches one warning. Such edits may result in merge conflicts between manual patches and changes from the generator, so her fix survives a new generation but can collide with what the generator changes.